**My integration reads `filename` from file events in the Compliance API Activity Feed, and it's blank everywhere, even on old records. Did I break something?**

Your code isn't the cause. Activities about a file, project document or artifact don't carry its name or title. As of September 24, 2026, the `filename` and `title` fields on these activities are always `null`, an empty string or left out entirely.

This also covers activities recorded before that date, so re-querying older history won't return names. Make your parser accept all three forms. Where you need the name, look it up separately by passing the activity's file, document or artifact version ID to the matching Compliance API metadata endpoint.